**Q: We call Claude through Google Cloud rather than the Claude app. Is the text watermark an app feature that we bypass?**

No. Claude's text watermark, an imperceptible mark embedded in generated text, is applied at the model level rather than by a particular app. All text that a supported Claude model generates carries it, whichever Claude product or surface the text comes from. That includes supported models accessed through the cloud partners AWS, Google Cloud, and Microsoft Foundry.

What matters is the model you call. For Claude Opus 4.6, Opus 4.5, Opus 3, Sonnet 4.6, Sonnet 4.5, and Haiku 4.5, output may not reliably carry the watermark when temperature, top_p, or top_k is set to a non-default value. Claude Opus 3's marking support is limited to first-party surfaces.